Two colleagues at a publishing house type the same budget question into their company's search project in Claude. Noor, in finance, gets figures from a planning file, while Sam, an editor, gets an answer that never mentions it. Sam wonders whether something is broken.

Claude enterprise search, available on Team and Enterprise plans, is permission-aware. Each user authenticates connectors with their own credentials and sees results only from data they have permission to access in the original systems. If Sam cannot open that planning file where it is stored, it will not appear in his search results either. All data access follows the organization's existing security controls and policies. Sam should confirm his permissions in the original system, since that is what determines whether the file can show up for him.